**Two kinds of incremental update in a stream**

Sofia wrote her own parser for a real-estate chat widget that shows Claude's output piece by piece. It assumes every incoming fragment is plain text, and it crashes when a fragment of another kind shows up.

In Claude API streaming, incremental updates arrive in `content_block_delta` events, and each one carries a delta, meaning a piece of new content. The Claude Cookbook's Retrieval Augmented Generation guide (July 2, 2024) names two delta types that such an event can contain: `text_delta` and `input_json_delta`. Sofia's parser handled only the first. The fix is to check which of the two types each `content_block_delta` event holds and to give `input_json_delta` its own branch. The event's `index` field identifies the content block that a text delta applies to, which tells her widget which block to update.